Single-page applications were within reach, but a production-quality product with databases, integrations and mobile deployment was another problem entirely. That was the situation under a setup of outage-prone models, multi-stage pipelines in which separate agents wrote code that was spliced in by hand, and retrieval-augmented generation (RAG) pipelines for finding relevant code and package documentation. Anthropic's customer case study describes this as the stack that Anything, a startup helping non-technical people create software, used before switching to Claude.